**Memo to administrators who manage Claude Desktop through the Enterprise Admin Console**

Several managed configuration keys of Claude Desktop behave in a particular way in organizations that have the Enterprise Admin Console.

Sign-in codes now depend on a console switch. Release v20.24353.0 (2027-01-05) tied `builtinBrowserSignInCodesEnabled` to One-time sign-in codes under **Organization settings > Desktop 3P > Capabilities**. Someone with administrator rights has to turn it on, since it starts off.

Site lists are shared. In the console, the built-in browser's allowed and blocked sites come from the site permissions that Claude in Chrome uses too. Release v20.12914.0 (2026-12-31) also changed `builtinBrowserDefaultDomainPolicy`: under `block`, a site in `builtinBrowserAllowedDomains` opened for Claude even if it was missing from `allowedEgressHosts`. Where `allowedEgressHosts` lists hosts, such a page loads pictures, files and frames only from allowed addresses, whether Claude or a user opens it.

`isLocalDevMcpEnabled` is no longer a way to stop Claude in Chrome. With v20.24353.0, `false` lost that effect in console organizations. The release made a second change to `false` that isn't limited to the console: local MCP (Model Context Protocol) servers of plugins that an administrator requires or installs for all users started in Code sessions, unless `allowedPluginMcpServers` is set.

Turning off two artifact features became faster. In v20.12914.0, `false` for `artifactsDesignEnabled` or `artifactsSlidesEnabled`, sent from the console or a configuration server, reached running apps without a restart. Folders added to `allowedWorkspaceFolders` gained similar treatment, except when the folder is read-only or selected by default, or another changed setting needs a restart. Removing a folder still requires one.